**Q: desk_agent eval, Acme manual: does the deductible come out of the tow bill too?**

No. In the desk_agent eval in anthropics/claude-cookbooks, step 9.7 of the made-up Acme Insurance manual states that "The deductible does not apply to towing or rental." The deductible reduces only the vehicle amount, meaning the repair or total-loss figure for the car itself. Towing is paid according to section 3.9 of the manual, and rental follows section 1.6 when a rental endorsement is on the policy. Both are then added on top of the vehicle amount when the settlement figures are totaled.